With automatic caching, the Claude API decides where prompt cache breakpoints go, so the developer does not position them manually. A breakpoint marks the end of a stretch of the request to be cached. The other approach is explicit cache breakpoints, chosen by the integration itself. A layout known to work comes from the Claude API skill in Claude Code: applied to Anthropic's measurement code, it set three breakpoints, one on the system block and one on each of the two most recent user turns.